**Which updates cover disabled admin requests and the member usage dashboard?**

*Two things I want to follow from the compliance feed: someone turning off certain kinds of member requests to admins, and someone hiding the usage dashboard from members. Are both on/off flags?*

Only the second one is a flag. Both are entries in the `updates` array of a `ClaudeOrganizationSettingsUpdated` activity, which Anthropic's Compliance API returns from `GET /v1/compliance/activities`.

`disabled_admin_request_types` tracks which admin request types are disabled. Its `current_value` and `previous_value` are arrays of strings, so compare the lists to see which request types were disabled or re-enabled.

`member_usage_dashboard_visible` records a change to the organization's member usage dashboard visibility setting, and its two values are booleans. On both types, the value fields are optional and can be null.